Moving a Claude Sonnet 4.6 workload between platforms changes the model string in only one case. From the Claude API to Microsoft Foundry, Claude Platform on AWS, or Claude Models on Google Cloud in either its Google managed or Anthropic managed form, the ID stays `claude-sonnet-4-6`. A move to Amazon Bedrock (bedrock-runtime) calls for a different value, `global.anthropic.claude-sonnet-4-6`. The two AWS-related options, Claude Platform on AWS and Bedrock, therefore use different IDs for the same model.